Translators at a localization agency want to rewrite the glossary instructions Claude follows in their project channel, without filing a ticket each time. The developer wonders whether the locked setup forces every tweak through an admin.

It doesn't, if the text lives in the channel's own Bundle. A Claude Tag Bundle holds things such as instructions, repositories, plugins, credentials, and domains. Under Claude Tag read-only mode, changing what a channel's own Bundle holds is allowed for people who can edit the channel, in addition to an organization owner or a Claude Tag admin.

The looseness goes further than editing. People can attach, detach, and delete a channel's own Bundle wherever it is attached, and each of these changes can affect what Claude can use in a channel. These rules belong to the Claude Tag API (beta, Claude Enterprise organizations only).